# Decision guide: which MCP group should hear your idea?

Before writing a Specification Enhancement Proposal (SEP) for the Model Context Protocol (MCP), identify its priority area and raise it with the relevant Working Group (WG). This guide covers areas 3 to 5 of the roadmap last updated 2026-11-16, whose items are plans rather than firm commitments.

**Your idea concerns how an agent reaches a server under its own identity or one delegated by a user.** Take it to the Agent Identity WG, which is forming in this period. Its planned focus is Workload Identity Federation, RFC 8693 token exchange and the Identity Assertion JWT Authorization Grant (ID-JAG) used by Enterprise-Managed Authorization, in coordination with the IETF OAuth and WIMSE working groups. Paul Carleton and Den Delimarsky are the Core Maintainers for Agent Identity and Enterprise-Ready Security.

**Your idea spares clients from ingesting a whole catalog up front.** That is progressive discovery, an experimental server-side mechanism to be defined by the Core Primitives WG, also forming, with a defined interaction with the caching work.

**Your idea involves range reads, hierarchical listing or scoped file operations.** The File Uploads WG continues that work. This topic and progressive discovery sit under Improved Primitives, where the Core Maintainers are Kurtis Van Gent, Peter Alexander and Den Delimarsky.

**Your idea is about how extensions are packaged, which role they bind (host, client, server, agent) or what SDKs must support natively.** These questions belong to the extension contract, planned by the SDK WG with the Core Maintainers. The contract would also handle capability additions as versioned changes to the extension and treat auth as its own area. Den Delimarsky and David Soria Parra are responsible for Improved SDK Developer Experience.